**Q: My reading is that under the algorithmic-art skill the whole drawing algorithm is up for customization, even though there's a template. Do I have that right?**

Yes. The algorithmic-art skill in the anthropics/skills repository builds on `templates/viewer.html` but marks several parts as VARIABLE, to be customized for each artwork. The entire p5.js algorithm is among them, including setup, draw and classes. So is the parameters object, which defines what the art needs. The sidebar's Parameters section also varies: the number of controls, the parameter names, the min, max and step values for sliders, and the control types, such as sliders or inputs. Finally, the Colors section is variable and optional, decided by the art's needs.